**Decision guide: organization level or workspace level in the Claude Admin API**

The Claude Admin API manages people at two levels. Organization members hold a `role`, such as `developer`, and workspace members hold a `workspace_role`, such as `workspace_admin`. Picking the right Python SDK method starts with deciding which level the change belongs to. In a Claude Console organization, make these changes with an `org:admin` access token in `ANTHROPIC_AUTH_TOKEN`, and clear `ANTHROPIC_API_KEY` first, because the key wins when both are present. The examples use `client = anthropic.Anthropic()`.

**The person isn't in the organization yet.** Invite them with `client.organization.invites.create(email="user@example.com", role="developer")`. The response carries the invite's `id`, `email`, `status` and `expires_at`.

**You know an email address but need the user ID.** Iterate over `client.organization.users.list(limit=10)` and match on `email`. Each user object also has `id` and `role`.

**Their organization role should change.** Use `client.organization.users.update("user_...", role="developer")`.

**They need a different role in one workspace.** Here the user ID comes first and the workspace is a keyword:

```python
client.organization.workspaces.members.update(
    "user_01WxYzAbCdEfGhJkMnPqRsTu",
    workspace_id="wrkspc_01JwQvzr7rXLA5AGx3HKfFUJ",
    workspace_role="workspace_admin",
)
```

**They are leaving one workspace.** Call `client.organization.workspaces.members.remove("user_...", workspace_id="wrkspc_...")`, which has the same user-first shape. The sibling methods `add` and `list` differ, taking the workspace ID positionally.

**They are leaving the organization.** Call `client.organization.users.remove("user_...")`, which needs no workspace argument.